Synchronization across the bridge between JS and native code is something to check whenever a Zoom Video SDK integration runs on a wrapper platform. Such platforms require that check, according to the Video SDK Flutter 5-Minute Preflight Runbook. The runbook belongs to the partner-built Zoom plugin for Claude in anthropics/knowledge-work-plugins and lists the requirement alongside its opening step of confirming the integration surface.